The "Commercial / regulatory in-house team (broad)" starter pack in the reg-feed-watcher source catalog, part of Anthropic's claude-for-legal regulatory-legal plugin, suggests which sources a broad in-house team should watch. It lists the Federal Register for all agencies of interest, SEC RSS, CFPB, DOJ Antitrust, DOJ Main, FCC, DOL, a BIS page watch, OFAC email, the European Commission Press Corner and the FCA. The catalog says to add IAPP and Lexology for aggregator coverage.